A middle school science teacher in Ohio asks for a lesson on ecosystems, and he needs it tied to the right official learning expectation for his subject and state.

In the `k12-lesson-plan-creation` skill (GitHub repository anthropics/k12-teacher-skills), one tool finds the academic standard in every subject: `find_standard_statement`, from the Learning Commons Knowledge Graph. When the Knowledge Graph tools are available, the skill has Claude call it with `academicSubject` and `jurisdiction`, which is the U.S. state, whenever those values are known. For this teacher both are known, so both are passed.

The Knowledge Graph also offers `find_curriculum_lessons`, which returns curriculum lessons. The skill tells Claude never to call that tool to locate a standard. In the skill's mathematics sequence, for example, `find_curriculum_lessons` runs only after the standard is resolved, because it takes the standard's `caseIdentifierUUID` as input.